**New to memory stores here. When I look at the version history, how can I tell that an agent made a change and not a person?**

Check the `created_by` field on each version that the Claude API's beta List Memory Versions endpoint returns. When an agent wrote the version during a session, it looks like this:

```json
"created_by": {
  "session_id": "sesn_011CZkZAtmR3yMPDzynEDxu7",
  "type": "session_actor"
}
```

The type `session_actor` marks an agent acting in a session, here by writing through the store's mounted filesystem at `/mnt/memory/`, and `session_id` is that session's `sesn_...` ID. It identifies the session itself, not the user or API key that started it. Other authors appear as `api_actor`, `user_actor` or `service_account_actor`.